Allowing or denying features of the Claude Office add-in in a granular way is done with a value called `access_policies`, which is shaped like IAM (identity and access management). To build that value, the Claude for Microsoft 365 Install plugin from the Claude marketplace offers a dedicated command, `/access-policies`, one of the six commands that the plugin includes.